Checking five drafts spread over five documents leaves Priya, a museum's marketing coordinator, flipping between windows to see whether they agree with each other. She also needs each draft separately to hand to different colleagues.

On Claude.ai she can have both. When she asks Claude to repurpose an exhibition essay into several formats, she requests an interactive artifact first, meaning a single output that showcases all the deliverables in one place for review, and then an individual file for each format. To have the artifact look like the museum's other materials, she attaches screenshots and asks Claude to match their design style:

```
Create an interactive artifact first so I can review everything in one place. Match the design style in the attached screenshots. Also, provide individual files for each format.
```

Priya reviews in the artifact and passes the separate files along.